**Failed check or refused value?**

A 400 from activating a customer-owned Google Cloud Storage bucket in Enterprise Frontier Safeguards (beta) has two possible meanings, and the instructions sit in a different place for each. When Anthropic refuses the region, the project number, or the bucket name, the Admin API error has no `error.details.error_code`, and you follow its `message`. When one of Anthropic's setup checks fails, you follow the `message` of every entry in `error.details.failed_checks`. That second case carries the code `storage_verification_failed`.